`user_profile_id` is an optional argument of `anthropic_external_key`, the Anthropic Terraform provider's resource for a CMEK external key config. It takes the ID of a user profile and binds the key to that profile. A user profile represents one of your customers, so a customer's key is bound to that customer's profile. A bound key can only be attached to a Workspace that has the same user profile, and the binding cannot be changed later.

```terraform
user_profile_id = "<user_profile_id>"
```